The FreshBooks connector for Claude offers eight accounting tools whose names start with `accounting__list_`:

- `accounting__list_clients`
- `accounting__list_credits_for_client`
- `accounting__list_estimates`
- `accounting__list_expenses`
- `accounting__list_invoices`
- `accounting__list_item_and_services`
- `accounting__list_payments`
- `accounting__list_recurring_templates`

The names cover clients, credits for a client, estimates, expenses, invoices, items and services, payments, and recurring templates. The connector reads from the user's FreshBooks account and changes nothing there.